# Questions and answers: turning on telemetry in Claude apps gateway

**Does Claude apps gateway collect Claude Code client telemetry out of the box?**
No. Client telemetry starts out disabled. It turns on for connected developers when an administrator configures `telemetry.forward_to`.

**Which settings are needed?**
Set `telemetry.forward_to` together with `listen.public_url`. The gateway then works as an authenticated relay for OTLP, the OpenTelemetry protocol. It pushes the OTEL exporter settings to connected Claude Code clients and forwards their OTLP traffic to every destination in the list.

**Will developers notice the change?**
Yes. Each interactive Claude Code client displays a security approval dialog for the settings that the gateway pushes.

**Does the gateway alter or summarize the data?**
It doesn't. Traffic is forwarded verbatim, with no aggregation.

**Why does my collector receive metrics but no logs or traces?**
Metrics only is the default for a destination. Sending logs and traces as well takes additional configuration under the gateway's `telemetry` settings, and traces are opt-in in Claude Code.

**Can I retrieve past telemetry from the gateway?**
No. The gateway neither buffers nor stores the telemetry that it relays.

**How do I choose where the data ends up, such as Amazon CloudWatch?**
Configure that in the collector. Point `telemetry.forward_to` at an OpenTelemetry collector, and the collector's exporter configuration alone determines where the data lands. On AWS, the AWS Distro for OpenTelemetry (ADOT) collector is one choice; it can export to CloudWatch, Amazon Managed Service for Prometheus, or any OTLP backend.